**Q: Claude sent three computer actions in one turn and the second one errored. Do I still run the third?**

No. With `computer_toolset_20260801`, a response often holds several `tool_use` blocks, called a batch action. Your loop has to go through all of them, not only the first, and run them one at a time in order. At the first failure, stop executing. Every block that remains still gets an answer, with this exact text:

```
Not executed: an earlier computer action in this turn failed.
```

So in your case the third action is skipped and answered with that line. If your agent loop isn't ready for batches, the tool parameters offer a way to limit Claude to a single action per turn.